The founder of a recipe website wants a better search box. Visitors should find dishes by typing words from the title, but also by describing a meal loosely, such as something warm for a rainy evening. He wonders whether both kinds of lookup can be built, and even combined, on the database he already uses.

The `mongodb-search-and-ai` skill in the MongoDB (Self-Managed MCP) plugin guides MongoDB users through implementing and optimizing three kinds of search: Atlas Search (full-text), Vector Search (semantic), and Hybrid Search. Full-text search fits matching on title words, semantic search fits the loose descriptions, and Hybrid Search is the third option the skill covers. The founder adds the MongoDB (Self-Managed MCP) plugin from the Claude marketplace, and `mongodb-search-and-ai` is the included skill meant for building search functionality.